**Skip all approvals in Chrome**

**Skip all approvals in Chrome** is a setting that the user turns on in Claude Desktop 20.3155 on third-party (3P). In that version, a task in **Skip all approvals** still asks before using a site through Claude in Chrome, Anthropic's browser extension, unless this setting is on. In every mode, Claude asks before each action on a site that Anthropic rates as high-risk and can't use a site that the admin blocks.